# Worked Example: Matching an MCP Inspector Run to Its Specifications

The MCP Inspector can run the full Model Context Protocol (MCP) login flow against an OAuth-protected HTTP server and then call a tool. It needs Node.js 22.23.4+, 24.22.1+, or 26.12.1+.

```bash
npx @modelcontextprotocol/inspector --cli http://localhost:3000/mcp --transport http \
  --protocol-era modern \
  --client-metadata-url https://app.example.com/oauth/client-metadata.json \
  --method tools/call --tool-name add --tool-arg a=2 b=3
```

The flag `--protocol-era modern` selects the 2026-07-28 protocol. Four specifications that MCP authorization builds on are worth having in mind during the run.

1. **Client identity.** `--client-metadata-url` points to a metadata document that you host, and the document's `client_id` must be identical to its URL, including any trailing slash. Client IDs that are URLs come from the OAuth Client ID Metadata Document draft (`draft-ietf-oauth-client-id-metadata-document-00`).
2. **Resource.** The client sends a `resource` value in the authorization URL and again with the token request. RFC 8707 is the Resource Indicators specification. If the authorization server rejects the value, possibly with `invalid_target`, register the server's URL exactly as clients send it, including the path and any trailing slash.
3. **Issuer.** The redirect returns a code and `iss`, which the client validates. Authorization Server Issuer Identification is specified in RFC 9207.
4. **Token.** The access token goes to the MCP server as a bearer token, and RFC 6750 covers Bearer Token Usage. If the Inspector prints `auth_required` after a successful login, the server refused the token. This request shows whether the status is `401` or `403`:

```bash
curl -i -X POST http://localhost:3000/mcp -H "Content-Type: application/json" -H "Authorization: Bearer <token>"
```